**When a search meets API overload in Claude Code**

An overloaded API doesn't end a web search in Claude Code on the first attempt. The request is tried again with backoff, a delay between tries. Should the failure persist, the outcome of the call is an error result. Claude Code applies this sequence of retry followed by error to search requests made through its WebSearch tool.